The ticket-deflector skill handles customer email inside the Claude Small Business plugin. It reads the message, looks up that customer's order and history, and drafts a reply matched to the situation. Its default tools are Atlassian, Gmail, HubSpot, Notion, PayPal, RingEX Chat, Shopify, Square, Stripe and Zoho Desk. As with the rest of the plugin, Claude shows the result before anything sends. Adding the plugin requires a Pro, Max, Ultra, Team or Enterprise plan.